At a hotel group, the concierge chatbot's developer wants it to read only two tourism sites, while the platform lead wants a site list maintained centrally for everyone.

Claude's web fetch tool supports both. While web fetch is on, an organization admin can set allowed or blocked domains on the Capabilities page of the Claude Console. Separately, the tool definition in a Messages API request can carry `allowed_domains`, meaning fetch only from these, or `blocked_domains`, meaning never fetch from these:

```json
{
  "type": "web_fetch_20250910",
  "name": "web_fetch",
  "allowed_domains": ["example.com", "docs.example.com"]
}
```

The developer has to pick one list, since a tool definition cannot combine `allowed_domains` with `blocked_domains`. An allow list suits the concierge. On Claude Managed Agents, the same fields go on the `web_fetch` entry of the agent toolset.